**Briefing: setup needs and non-default policies of the Claude Code iMessage plugin**

*Subject.* The iMessage channel plugin, `imessage@claude-plugins-official`, connects iMessage on macOS to a Claude Code assistant. Its `/imessage:configure` skill checks setup and orients the user on access policy.

*Credentials.* None are stored. The plugin opens `~/Library/Messages/chat.db` directly, so the channel uses no token and has no `.env` file.

*Operating-system setup.* Two items exist. The first is Full Disk Access, the macOS permission the server needs to read chat.db. The second is an Automation prompt that appears once, when the server first sends. `/imessage:configure` can test the first but has no way to check the second.

*The `disabled` policy.* This direct-message policy drops every message except self-chat, meaning texts that the user sends to themselves from a device signed into their Apple ID.

*The `pairing` policy.* Pairing auto-replies a code to every contact who texts the Mac, and the database the plugin reads is the user's personal one. When a user requests `pairing`, the skill instructs Claude to push back by laying out that auto-reply-to-everyone consequence. Acceptance depends on two conditions together: the user insists, and the user confirms a dedicated line with few contacts. The skill says that such a case is fine, "but treat it as a one-off, not a recommendation." Its recommended route is the default `allowlist` policy, under which the user names the senders who are let through.